A hotel group swapped Claude Opus 4.8 for Claude Opus 5 in its guest-messaging desk and left the instructions as they were. Answers are no better, and finance has flagged a higher cost per conversation.

The carried-over system prompt is a likely cause, and a prompt audit is the remedy: reviewing the prompt against the model now running and removing patterns written for the older one. In early August 2026, Anthropic evaluated this on 44 support tickets. Prompts written for Claude Opus 4.8 cost 36% more per ticket on Claude Opus 5 than on Claude Opus 4.8, at unchanged accuracy. After the audit they cost 14% less on Claude Opus 5 than before it, about 3.43 down to 2.93 US cents per ticket (the 14% comes from unrounded means).

The developer should run past guest messages through the old and audited prompts, comparing cost and accuracy.